Getting a Slack workspace's channels and linked-user DMs to answer with the New version, which is Claude Tag, does not require visiting each channel. Pairing the workspace makes New the default for all of them. What an admin has to check is whether pairing has happened: a paired workspace is on Claude Tag already, and an unpaired one needs setup to be run. The place to begin is `claude.ai/admin-settings/claude-tag`.